Deshawn coaches a youth swim team and wants to pick up the training schedule that he and Claude sketched two weeks ago. He is hunting for a special command to bring it back. Claude's chat search needs no command: once it is rolled out to an account, it is enabled by default, and he uses it by asking naturally. "What did we discuss about the training schedule?" works, as does "Let's continue where we left off with the swim season."

These searches use Retrieval-Augmented Generation (RAG), meaning that Claude retrieves relevant past context to use in its reply. Each search appears as a tool call in the current chat, so Deshawn can see that it happened. Searching past chats requires a paid plan: Pro, Max, Ultra, Team, or Enterprise.